The outer skill, also called the improver skill, is the observer agent in Warp's self-improvement loop for agents. Unlike the base skill, which holds the domain knowledge used on each task, the improver runs on a schedule rather than per task. On each run it pulls the accumulated human feedback, compares what the agent suggested against how humans responded, and proposes a small, focused edit to the base skill.